A platform engineer named Lucía held off on using Anthropic's records for individual users in her Python service until the feature was generally available. She also wants to see which users have had action taken against them and how users relate to workspaces.

User Profiles in the Anthropic Python SDK reached each of these points in a different release. Version 1.16.0 (2026-10-20) made User Profiles generally available. Version 2.1.0 (2026-10-21) added enforcement status, enforcement actions and a filter to user profiles. Version 2.4.0 (2026-11-02) added the `user_profile_id` field to External Keys and Workspaces. Lucía needs 2.4.0 or later for all three. Moving there from a 1.x release crosses 2.0.0, whose support for API version 2026-10-21 was listed as a breaking change.